Flourish Financial, a Claude marketplace listing aimed at financial advisors, claims three practical benefits from connecting Flourish with Claude. In the listing's words, advisors "can accelerate routine analysis, streamline client meeting prep, and support recurring tasks." The connection is made through the Flourish MCP Server, which brings Flourish client data, invitations and account information into Claude.